**Staying or changing: the three choices compared in The Code Modernization Playbook**

According to The Code Modernization Playbook, an Anthropic guide on claude.com, organizations do not have to pick between modernizing their code and shipping their "next great feature." The guide presents this claim as "the good news" after describing three choices that IT and engineering organizations, its intended readers, are facing. Each choice pairs an option that leaves things as they are with an option that changes them.

| Subject of the choice | Staying as is | Changing |
|---|---|---|
| Legacy systems | Maintain them | Upgrade them |
| Engineering effort | Keep the lights on | Allocate engineering resources to migrating the codebase to Python or Java |
| Architecture | Stick with a battle-tested monolith | Decompose the monolith into microservices |

Legacy systems are older systems that remain in use. A monolith is software built as a single unit, while microservices split an application into smaller separate services.

The playbook's wording attaches a cost to change in two of the rows. The engineering resources that a migration to Python or Java would take are "precious," and breaking up a monolith is a "complex journey." The monolith that would be replaced is credited as "battle-tested."

For organizations weighing these options, the playbook says that it supplies "actionable strategies" for identifying modernization opportunities with two qualities. They should be high-ROI, that is, high in return on investment, and they should align with strategic business objectives.